**Decision guide: how much may the agent do here?**

Anthropic's AI-native SDLC playbook (August 21, 2026) sets Claude's freedom to act according to the situation. These cases come from its CI/CD play in Stage 5: Deploy and its "closing the loop" play in Stage 6: Maintenance.

**The job writes to the repository.** Fixing lint, updating generated docs and addressing review comments via @claude mentions are allowed, behind the gates that already exist. Branch protection delivers the result as a PR, and the agent cannot push to main.

**The job seems to need credentials.** Agent jobs run in containers under a network policy and use short-lived scoped tokens. Production credentials are absent by default.

**The job needs to deploy.** Give the agent MCP tools for deploy, status and rollback, each scoped per environment. Its powers are then an allowlist rather than a shell script with credentials. The environment decides the rest:

- In development, the agent deploys freely.
- In staging, its autonomy is somewhere in the middle.
- In production, the agent prepares the release and the release manager authorizes it. A hook, which is a script that runs before Claude acts and can allow, ask or block, enforces the production gate.

**A monitored metric has left its control band.** A deterministic script compares the metric with its rolling baseline, and version-controlled config maps the size of the breach, in standard deviations (σ), to a response:

- At 1σ, the script logs the breach and does nothing more.
- At 2σ, it invokes Claude read-only for a diagnosis.
- At 3σ, Claude may act by one of two routes only, opening a PR into the review gate or triggering a pre-approved runbook.